Update Plugin Marketplace, a beta organization endpoint of the Claude API, sets the default installation setting of one of the organization's own plugin marketplaces. Any Plugin in that marketplace that has no setting of its own takes the default as its organization-wide setting. The default also applies to Plugins added to the marketplace later. The marketplace is identified by `{marketplace_id}` in the path:

```
POST /v1/organizations/plugin_marketplaces/{marketplace_id}
```